**Do product managers really write code on the Claude Code team?**

Yes. At Code w/ Claude SF 2026, Fiona Fung, Director of Engineering for Claude Code and Claude Cowork, said "Our PMs code a lot now." She presented this as part of a wider blurring of roles that Claude and AI brought to the team. Nontraditional coders were able to do more engineering with Claude, and the shift ran the other way as well, with engineers taking on things like content and design that were traditionally not on the technical side. The earlier arrangement she contrasted it with had fixed roles: engineers write code, PMs plan, and designers design.